**Design note: an internal model gateway under CVP Specialized Access**

*Context.* A security team holds Specialized Access in Anthropic's Cyber Verification Program (CVP) and calls the model through Anthropic's first-party API. It plans to run its own gateway in front of the model and its own service for issuing credentials. Approved Users are the people admitted under the grant.

*Admission.* The gateway accepts only Approved Users or their workload identities, and it rejects all other callers.

*Upstream credential.* The gateway uses a short-lived credential of its own. A stored static key is ruled out for a second reason as well: on Anthropic's first-party API and Console, static or long-lived API keys are not permitted. That ban extends to interactive use of Claude Console, Claude for Enterprise, Claude Code, and other Anthropic application surfaces. All users and workloads authenticate with short-lived credentials that the platform's native identity service issues and manages.

*Credentials we issue.* Anything our own systems issue expires within 12 hours. People receive a credential only after phishing-resistant multi-factor authentication, and services only after a verified workload identity. No static credential may remain on endpoints, in source code, or in shared stores. The keys and secrets able to issue model credentials live in a secrets manager or key management service with access logging.

*Logs.* Gateway logs and transcripts are readable only by Approved Users and by our security, IT-administration, or trust-and-safety teams.

*Revocation.* We must be able to revoke any compromised credential or identity within 24 hours, so the design covers both human accounts and workload identities.

These gateway, credential-system and revocation rules are identical under Red Team Access.